**What sec-default calls on `$`**

sec-default, the organization security mod built into Claude Code, has hooks of the form `($, e, next)` and makes three groups of calls on `$`. It uses `settings.read`, `session.info` and `ui.log`, logging to the debug log and printing the one line a person reads when something held over their plugin. It uses `ui.ask`, `store.get`, `store.set`, `fs.read` and `fs.write` for `forceHotReloadPrompt`. With `tool.check`, `fs.stat`, `fs.list` and `env.get` it tells whether a mod repeats a call or writes a settings file or a listed mod, and whether the plain prompt holds. It continues to the `append` tier with `next.to`, which only managed-tier plugins may do.